Adversarial review, stakeholder updates, OKRs (objectives and key results), sprint planning and PRDs (product requirements documents) all appear in the listing of a single Claude marketplace plugin on claude.com. That same listing also includes launch planning, pricing, strategy, competitive analysis and market research, which brings the count to ten product management tasks. The plugin that claims this range is Leeward Product Management Toolkit.